**Q: My runners still need a direct route to the Anthropic API even with the Agent Proxy in place, right? And DNS?**

Generally not. A Claude Code self-hosted runner behind the Agent Proxy (public beta) should have outbound access to the proxy only, apart from the exceptions in the runner egress rule. The proxy carries the runner's Anthropic API calls.

For the runner's user or pod, block the internet, internal hosts, DNS, and cloud metadata. Block the Anthropic API as well, with two exceptions: runners that register directly, and the period of a proxy rollback. The egress rule also covers when to limit egress, and switching existing runners to it means replacing them, which interrupts their sessions and can lose unpushed work.